The discover-brand skill in the Brand Voice plugin has a warn-but-proceed rule for primary file storage platforms. If Google Drive, Microsoft 365 and Box are all unconnected, Claude is told to warn the user and continue. The warning says that brand documents frequently live on these platforms, that results may have significant gaps, and that the user should consider connecting Google Drive or SharePoint.